A regional bar chart plotted market share while the growth rates sat in its legend text, which hid the key insight: "rest of world" had the smallest share and the highest growth rate. The presenter described that problem and said the audience should immediately see which regions are large today versus which are growing fastest. The replacement was a native, editable clustered horizontal bar chart with proportionally scaled bars showing both dimensions. Swapping out a chart from a description like this is a capability of Claude for PowerPoint.